A person who sends only a few short messages in Claude Code can still use a lot of Claude's working memory. Suppose one request leads Claude to read several files, run a command and receive the output of its tool calls. The request, the files, the command, the tool calls and their results all count, and they draw on one shared, limited space. That space is the context window, and every one of those inputs and actions takes up part of it.